# Sessions that summarize at about 200K tokens

You notice that Claude Desktop on third-party (3P) sessions compact their conversations around 200K tokens although the model behind your LLM gateway can take more. When the model ID is one that sessions don't recognize, such as a routing alias, declare a bigger window, then ask the user to relaunch the app and begin a fresh session. The next check, whether the gateway accepts the header value, applies if you previously marked the model or set `supports1m`.